Should Cowork and Claude Code data arrive while users are working, or be fetched once the work is done? For a stream of event-by-event telemetry delivered during the activity to systems you operate yourself, use OpenTelemetry (OTEL), through Cowork's OpenTelemetry logging or Claude Code monitoring. For a retained transcript of each session, requested from Anthropic later, use the session endpoints of the Compliance API. Some of the data overlaps between the two, but they serve separate purposes.